# Troubleshooting: split panes for Claude Code agent teams

Agent teams are an experimental Claude Code feature, enabled with `CLAUDE_CODE_EXPERIMENTAL_AGENT_TEAMS=1`, in which a lead session spawns teammate sessions. The `teammateMode` setting in `~/.claude/settings.json` decides whether teammates run in-process in the main terminal or in split panes.

**No panes appear, and Claude Code is running outside tmux and iTerm2.** The `"auto"` value uses panes only inside tmux or iTerm2. On macOS, Linux or WSL, install tmux through your system's package manager, change the setting and restart:

```json
{
  "teammateMode": "tmux"
}
```

The panes now live in a separate tmux session. Find the `View teammates` line at the Claude Code prompt, copy its command, and run that command in a second terminal to watch them.

**Panes don't open in the iTerm2 window.** Confirm that the `it2` CLI is installed and that **iTerm2 > Settings > General > Magic > Enable Python API** is on. If a setup prompt for `it2` shows up, select **Install it2 now**. To use iTerm2's own panes, set this and restart:

```json
{
  "teammateMode": "iterm2"
}
```

This value has a cost: teammates start only when Claude Code runs in iTerm2 with `it2` set up.

**Teammate usage is missing the tags set with `/tags`.** Usage from teammates running in iTerm2 panes without tmux isn't tagged. When you combine split panes with usage tags, run under tmux. `tmux -CC` in iTerm2 counts as tmux, so you can stay in iTerm2 and still have teammate usage tagged.